**Adaptive thinking is missing from two older models**

Adaptive thinking, the Claude API mode selected with `thinking.type` `"adaptive"` and tuned with `output_config.effort`, isn't offered on Claude Haiku 4.5 or Claude Opus 4.5. Extended thinking, which uses a fixed budget, is the single thinking mode those models have. Requests to them keep `thinking.type` as `"enabled"` and keep `budget_tokens`. The budget comes out once the application moves to a model that has adaptive thinking. Claude Opus 4.5 is itself deprecated and has a retirement date and a replacement model.